One constant, `0.1`, prices every cached read in the billing module of a multi-model homework helper. After newer models were added, the module started overstating costs for some of them.

A cache read (fetching a stored prompt prefix from the prompt cache) is priced as a multiple of base input, and the multiple varies by Claude model. A lookup keyed on display names fixes it:

```python
READ_MULTIPLIER = {
    "Fable 5.2": 0.025, "Mythos 5.2": 0.025,
    "Fable 5.1": 0.025, "Mythos 5.1": 0.025,
    "Opus 5.6": 0.05, "Opus 5.5": 0.05,
    "Sonnet 5.6": 0.05, "Sonnet 5.5": 0.05,
}
multiplier = READ_MULTIPLIER.get(name, 0.1)
```

All other models use the standard 0.1x. Matching on the family name alone would be wrong: Claude Fable 5 and Claude Mythos 5 stay at 0.1x, even though their 5.1 and 5.2 versions use 0.025x.